**`max_list_cost` must clear the consumed cost, strictly**

`max_list_cost`, the cap in a Claude Managed Agents (beta) session budget, may move up or down in a session update. The single bound is the list cost that the session has already consumed: the new value has to be strictly greater than it. Matching the consumed cost exactly is not enough. An equal or lower value fails with a 400 error reading `budget.max_list_cost must be greater than the session's consumed list cost`. List cost is the session's consumption priced at public list rates.